**Interrupting Claude Code without losing progress**

Suppose Claude is partway through a task and you want to change its course while holding on to what has happened so far. Claude Code lets you halt the current turn with the earlier work preserved, then give new direction. You do that by hitting `Esc`. If what you need to halt is a subagent running in the background of a terminal session, use the dedicated stop shortcut for background subagents.